**No up-front thinking on Claude Sonnet 5.5**

How can Claude Sonnet 5.5 start a Messages API response without thinking first, when `thinking: {"type": "disabled"}` gives a 400 error on that model? A different type removes the up-front thinking while returning progress updates with text:

```json
"thinking": {"type": "between_tools"}
```

Add nothing else to the object. At `xhigh` or `max` effort (`output_config.effort`) the request fails with a 400 error, and at `low`, `medium` or `high` it works. Don't reuse `"between_tools"` on Claude Sonnet 5.6 or any other model, because only Sonnet 5.5 supports it.